When several pictures go to Claude at once, the prompt and any later turns need a way to say which one they mean. The solution on the Claude API is to precede every `image` block with a brief `text` block naming it. The `user` content array below, written in Python, alternates label and image before asking the question; the two data variables contain base64-encoded PNGs.

```python
content = [
    {"type": "text", "text": "Image 1:"},
    {"type": "image", "source": {"type": "base64", "media_type": "image/png", "data": image1_data}},
    {"type": "text", "text": "Image 2:"},
    {"type": "image", "source": {"type": "base64", "media_type": "image/png", "data": image2_data}},
    {"type": "text", "text": "How are these images different?"},
]
```